While documenting a deployment for a concert-ticketing company, a developer builds a table that pairs each server option with its `CMA_` environment variable. Three rows stay blank, and no amount of searching fills them.

Those rows are correct as they are. On a self-hosted Claude Managed Agents server, these three model-related settings are file only and have no environment variable:

- `models.settings`, which changes the built-in model catalog
- `compaction.triggers`, which sets the context size at which a turn compacts its history
- `pricing.models`, which gives each model's `input` and `output` prices

Each one is keyed by model ID and belongs in the YAML settings file. With Docker Compose, that file is `compose.config.yaml`, next to `docker-compose.yml`. On Kubernetes, it is the `server.config` value of the server Helm chart, edited in the values file.